**How do I give a Managed Agents session a file I uploaded?**

*I have files stored through the Claude Files API and want my agent to work with them. Can it edit them in place in its sandbox?*

It can read mounted files but not edit them in place. Claude Managed Agents offers two ways to hand over an upload.

One is mounting it in the session's sandbox as a session resource. Mounted files appear under `/mnt/session/uploads` and are read-only. The other is referencing the file's `file_id` in an `image` or `document` block of a `user.message` event, which makes the file part of the message you send.

If you want a changed version back, have the agent write it to `/mnt/session/outputs/`, where files can be downloaded with the Files API.